An invitation that nobody answers does not stay open forever. The server gives each Claude Enterprise invite an `expires_at` value, and once that passes the Admin API reports it as `expired`. If the recipient acts on the invitation email first, it shows `accepted`. Between creation and either outcome it is `pending`, the only status in which it can be withdrawn. A different address or role calls for withdrawing the pending invite and issuing a new one.